A backend engineer building an internal status board notices that his call to fetch batch jobs from the Claude API returns only 20 entries, although the Workspace holds several hundred. He suspects a bug.

Nothing is broken. The List Message Batches endpoint, `GET /v1/messages/batches`, returns results in pages, and its optional `limit` query parameter sets how many items come back per page. When `limit` is omitted, it defaults to `20`. Any value from `1` to `1000` is allowed. To show up to 500 batches at once, he adds the parameter to the URL:

```bash
curl "https://api.anthropic.com/v1/messages/batches?limit=500" \
    -H 'anthropic-version: 2026-10-21' \
    -H "Authorization: Bearer $ANTHROPIC_API_KEY"
```

Because the newest batches come first, a small widget that shows only the latest job can use `limit=1`.